**Removing a Claude skill version with an `api-key` header**

A key sent in the `api-key` header is what authenticates a skill version deletion against a `services.ai.azure.com` host. In the command below, `$ANTHROPIC_FOUNDRY_RESOURCE` supplies the resource name in the hostname, `$ANTHROPIC_FOUNDRY_API_KEY` supplies the key, and `$SKILL_ID` and `$VERSION` select the skill and the version to delete:

```bash
curl https://$ANTHROPIC_FOUNDRY_RESOURCE.services.ai.azure.com/anthropic/v1/skills/$SKILL_ID/versions/$VERSION -X DELETE -H 'anthropic-version: 2026-10-21' -H "api-key: $ANTHROPIC_FOUNDRY_API_KEY"
```

This is how the Claude API's Delete Skill Version endpoint is called on Microsoft Foundry.